Summarizing at 150,000 input tokens, continuing the response without a pause, and using the model's own default summarization prompt: this is the behavior a Claude Messages API request gets from beta threshold compaction (header `compact-2026-01-12`) when nothing is customized. Those three defaults belong to `trigger`, `pause_after_compaction` (`false`) and `instructions` (`null`), all of which may be left out. One parameter cannot be omitted from the entry in `context_management.edits`. That parameter is `type`, and its only accepted value for this edit is `"compact_20260112"`.